**Q: Background compaction on the Claude API sounds like a free win. What's the catch?**

The catch is a larger peak prompt. With background compaction, a separate on-demand request (beta `compact-2026-09-04`) writes the summary while the conversation goes on, and the turns sent during that time still carry the full history. In the Claude Cookbook's latency demo of November 2, 2026, a ten-claim conversation peaked at about 70,000 prompt tokens with background compaction. Compacting at a 50K-token threshold (beta `compact-2026-01-12`) peaked at about 56,000, and no compaction reached about 96,000. Plan for that extra growth by asking for the summary early enough that the turns sent while it is being written still fit in the model's context window.